After on-demand compaction (Claude API beta, header `compact-2026-09-04`), the `compaction` block, which holds the signed summary, replaces the messages that it covers. Continuing takes three steps: remove the summarized messages, place the block first in `messages`, and append the next turn behind it. With a history of user 1, assistant 1, user 2 and assistant 2, all four messages are dropped, and the following request contains just the block and user 3. That request sends the beta header too.